Support for `system.message` in Claude Managed Agents, the event that appends system-level context during a session, depends on the agent's primary model. These models accept it:

- Claude Fable 5.2, Claude Fable 5.1 and Claude Fable 5
- Claude Mythos 5.2, Claude Mythos 5.1 and Claude Mythos 5
- Claude Opus 4.8 and later
- Claude Sonnet 5.5 and later
- Claude Haiku 5.5

Claude Sonnet 5 is not supported.